**Enum with a few hundred category codes, Claude returns codes that aren't in it. Fix?**

For Claude API tools, values that fall outside an enum (the fixed list of allowed values for a parameter) have two likely causes: strict mode is missing, or the enum is too large. A list of several hundred codes points toward the second, and it's also worth checking whether the tool has `strict: true`.

You can fix it in either of two ways. One is to shrink the enum, for instance by dropping codes that this tool never needs. The other is to add `input_examples` to the tool, with sample inputs that show valid choices from the list.